An in-editor programming helper built on the Claude API sends a summary of the user's code base with every completion request. Its refactoring agent makes things worse: each tool call and each round of edits means another API call repeating the same material, and responses feel slow.

Prompt caching targets this pattern by letting the API resume from an already processed prefix. Coding assistants can keep relevant sections or a summarized code base in the prompt to improve auto-complete and code base Q&A. Agentic tool use benefits because each step typically needs a new call. Conversational agents also see lower cost and latency in extended chats, especially with long instructions or uploaded documents.

In the Messages API, the developer opts in with `cache_control`: at the top level for the agent's growing history, or on the code summary's last block for explicit control.